# Self-test: platforms and data eligibility for Claude message threads

Message threads are a beta Messages API feature on Claude Platform. A request that includes `thread` lets the server keep the conversation briefly, so later turns upload only new messages. Answer each item before reading its solution.

**1. Name every platform that supports message threads, with its status.**

There are four: Microsoft Foundry, Claude Models on Google Cloud (Anthropic managed), Claude Platform on AWS, and the Claude API. The status is beta on each one.

**2. Claude Platform rates features in two data handling categories, zero data retention (ZDR) and HIPAA. What do message threads receive?**

"Not eligible" appears under both ZDR and HIPAA.

**3. True or false: once a developer sends `/v1/messages` requests with `thread`, their use of other ZDR eligible features is affected.**

False. Message threads are themselves outside ZDR, but using them leaves a developer's use of other ZDR eligible features unaffected.

**4. An organization has HIPAA readiness enabled and sends a request with `thread`. What should it expect?**

Threads do not support such organizations. The API rejects most unsupported requests with a 400 error and the code `thread_unsupported_request`, and `hipaa` is the value of `error.details.unsupported` that names this condition when the field is present. A request that meets several unsupported conditions gets an error that names only one of them. The full conversation can be sent without `thread` instead.

**5. Does a rejected request of that kind consume tokens?**

No. The API returns `thread_unsupported_request` before the model runs, so the request uses no tokens.